Dmitri built an in-house language server that prints startup messages to standard output. When adding it to a Claude Code plugin, he reasoned that asking for a socket connection would keep those messages out of the protocol stream.

That setting won't help him. In the plugin manifest, `.claude-plugin/plugin.json`, each `lspServers` config has an optional `transport` field that accepts `stdio`, the default, or `socket`:

```json
{
  "lspServers": {
    "rules": {
      "command": "rules-ls",
      "transport": "socket",
      "extensionToLanguage": { ".rules": "rules" }
    }
  }
}
```

Claude Code accepts this config, yet it runs every language server over stdio (standard input and output) regardless of the value. The stdout protocol rules therefore apply to all servers, including those marked `socket`. Dmitri has to make his server follow those rules instead of relying on `transport`.